Unified Claude, the merged chat and Cowork experience in Claude Enterprise, has a default rule for when Claude acts on its own. Inside its cloud workspace, Claude works on files and code without asking. For most actions outside that workspace, it asks first. The word "most" matters, since the default doesn't cover every outside action. Whether an individual user can change this behavior is decided by the organization.